**Coming from webhook-style systems here. What callback URL do I register so Claude Managed Agents can push jobs to my self-hosted sandbox?**

There is nothing to register, because work isn't pushed to you. Connectivity for a `self_hosted` environment is outbound-only. You run a worker process, and it long-polls Anthropic's work queue, meaning it holds a request open while waiting for work to arrive. Anthropic never dials into your network.

So the thing to set up is a worker that can reach Anthropic from your side. Either the SDK's `EnvironmentWorker.run()` loop or the CLI command `ant beta:worker poll` does the polling. Both pick work up from the queue, and tool execution then happens on infrastructure you control.